Support agents at a podcast-editing service need a script for two kinds of ticket: customers whose AI features work only some of the time, and customers who appear to be cut off. The service calls the Claude API with a user profile for each end customer, and Anthropic can place either of two enforcement actions on such a profile.

A restriction limits how Anthropic serves the end customer until the restriction ends. Some of that customer's requests might still succeed, so intermittent results are possible.

A ban means that Anthropic has stopped serving the end customer where the ban applies and doesn't plan to serve them there again. Bans carry no end date, and the end customer can't clear one. The script should therefore avoid promising a banned customer a return date or a fix they can perform themselves. Each entry in the profile's `enforcement_actions` list has a `type` of `restriction` or `ban`.